A video game studio's support site has its own back end between players and Claude. To show progress on long troubleshooting answers, the browser asks that back end every second whether more text is ready, and the reply appears in jerky bursts.

Server-Sent Events (SSE) suit this job. SSE allows real-time streaming of responses from the server to the client, which gives a smooth, interactive experience when working with LLMs. It is one of the characteristics that the HTTP service around a Claude support chatbot can have, whether that service is built with Flask, FastAPI or a similar framework. The studio's service uses the Anthropic Streaming API to support streaming responses and passes the text to the browser over SSE. The front end handles the incoming chunks and displays each one when it arrives, so the repeated polling can be removed.